Suppose an admin picks **My organization** at 9:00 for a Claude Platform workspace that uses Anthropic-managed storage. The choice may not apply until 11:00, because this kind of change needs as long as 2 hours. What the admin has switched off is Anthropic Human Review, which lets a small, specialized team at Anthropic examine what automated safety monitoring finds. Picking **Anthropic** would switch it on, with the same delay. Both options sit under **Who reviews flagged cases?**, provided the Claude Console displays that setting.